# Terms Used in a Preserved-Thinking Eval Experiment

This glossary is for developers validating a Claude API harness on Claude Fable 5.2, Claude Mythos 5.2, Claude Fable 5.1, Claude Mythos 5.1, Opus 5.5 and later, Sonnet 5.5 and later, or Claude Haiku 5.5.

**Preserved thinking.** Each `thinking` block's `signature` records the conversation and the model that produced it. Rewriting earlier turns breaks the match for the blocks that follow.

**Three-arm protocol.** An A/B/C experiment for projects that have an eval. Arm 1 is the current harness, Arm 2 measures it with `drop_block`, and Arm 3 tests the fix.

**Frozen inputs.** The one input set shared by every arm. It does not change between arms.

**`drop_block`.** The behavior that loses the reasoning after an edit point, as opposed to `error`, which fails the request. In this experiment it belongs in the eval runner's configuration only.

**The join.** In Arm 2, `input_transformations` is captured response by response and matched to each conversation's score and token usage. The result quantifies how much worse, or how much more token-hungry, the conversations with dropped reasoning were, if at all.

**Arm 3.** A second `drop_block` run, made after the migration fixes are in the harness.

**`prefix_binding_mismatch` entry.** The kind of entry that Arm 3 aims to eliminate from the test slice. A zero means something only when the slice replays thinking on most turns and was captured on the target model.

**Model-check entry.** The product of a different check, which decides whether the current model can read a block at all. These are tallied apart from prefix mismatches, so they fall outside Arm 3's zero target.